While a hotel group's developer installs the connection between Claude and its housekeeping scheduler, the install stops with status 400 and the words `maximum of 2 non-archived certificates`. The quick idea is to delete either old certificate and retry.

An MCP tunnel in Claude Enterprise holds at most 2 certificates, each a certificate authority (CA). An Owner sees the same condition in claude.ai as **Limit of 2 certificates reached**. To make room for a new CA, the Owner revokes an unused certificate together with the person who runs the tunnel stack.

Picking one at random is risky. When a CA is revoked, requests fail immediately on any install that still uses it, until an Owner adds it again or you replace it. After the revocation, run setup again, or add the cluster or host again if the failed install was removed. Then test the tunnel with a tool call.